Bringing a spreadsheet tab up to date does not have to mean exporting the same data a second time. In Claude Sheets, the spreadsheet feature in Claude, a tab can be filled from a connector, and a click then refreshes it. Anthropic's changelog entry on the general availability of Claude Sheets gives this fill-and-refresh capability the name connected sheets.